A solo developer building a recipe app wants to remind users when a timer ends, but she has never wired up notifications and dreads the setup. The OneSignal plugin, listed in the Claude plugin marketplace, is meant for this job. Its listing describes it as "OneSignal onboarding for coding agents." Working from Claude Code, the plugin takes on three tasks in her own app: it installs the OneSignal SDK, sets up her push credentials, and verifies that a real notification reaches her device. The third task means she does not stop at code that merely looks finished; a message has to arrive on her phone. To begin, she installs the plugin, opens her project in Claude Code and describes what she wants, for example "Set up OneSignal in this app".